Managed Agents is a beta feature of Claude Platform that the Anthropic C# SDK supports. Its entry points sit under `client.Beta`: `client.Beta.Agents` for agents, `client.Beta.Sessions` for sessions and `client.Beta.Environments` for environments. Related namespaces are supported alongside these three, so they are not the complete list of what the SDK offers for Managed Agents.